A Python developer who wants fields extracted from text by the Claude API first defines those fields as a Pydantic `BaseModel` class. The class itself is then handed to the request as `output_format`. The Python SDK method that accepts it is `client.messages.parse`, which uses structured outputs (responses that follow a schema sent with the request). Here `claude-opus-5-6` extracts a customer name and a date:

```python
import anthropic
from pydantic import BaseModel


class Invoice(BaseModel):
    customer_name: str
    date: str


client = anthropic.Anthropic()
invoice_text = "Date: 2024-01-15, Customer: Acme Corp"

response = client.messages.parse(
    model="claude-opus-5-6",
    max_tokens=4096,
    output_format=Invoice,
    messages=[
        {"role": "user", "content": f"Extract invoice data from: {invoice_text}"}
    ],
)
```